**Q: No rule mentions `gh`, yet my Claude Code skill aborts on its `` !`gh pr diff` `` line. I'm not in auto mode. How do I let it through?**

Outside auto mode, Claude Code aborts a skill invocation whenever an injected command's permission check returns anything other than allow. Pre-approve an unmatched command with `allowed-tools`:

```yaml
---
name: pr-summary
description: Summarize changes in a pull request
allowed-tools: Bash(gh *)
---
```

This has limits. A command that a deny or ask rule matches still aborts. If `/status` in the session lists the skill under `allowed-tools ignored this session`, only managed permission rules apply and the field has no effect. Claude Code also ignores `allowed-tools` for Bash commands that contain `git`, or that it can't parse, when the closest repository looks bare.